# Worked example: cookie import with a two-site allowlist in Claude Desktop on 3P

An administrator runs Claude Desktop on third-party (3P) on macOS and Windows devices, configured by a bootstrap server. Claude should work only in the documentation site and the wiki, and users want those sites to open already signed in.

**Step 1: limit the sites.** The server returns this JSON, the form that the Linux managed file also uses:

```json
{
  "builtinBrowserEnabled": true,
  "builtinBrowserDefaultDomainPolicy": "block",
  "builtinBrowserAllowedDomains": ["docs.example.com", "wiki.example.com", "*.wiki.example.com"]
}
```

**Step 2: allow the import.** With devices on version 20.12914.0 or later, the administrator adds `"builtinBrowserDataImportEnabled": true` beside `builtinBrowserEnabled`. The key is off until set. An organization managed from the Enterprise Admin Console couldn't take this step, as the key isn't available there.

**Step 3: users import.** Each user opens the pane's menu, selects **Import cookies…**, and chooses a browser and websites. The supported browsers are Chrome, Edge, Brave, and Firefox, but Windows users can import only Firefox's cookies. Every website is selected at first, including banks and email, so users narrow the choice to the sites they need. An import from Chrome, Edge, or Brave copies the websites' local storage too, because some sites keep sign-ins there.

**Result.** Claude uses the imported websites as the signed-in user, under the site policy above and Anthropic's site safety check. A sign-in to the organization's single sign-on can come along and open its other websites too. A sign-in that would have ended when the original browser closed lasts 30 days in the built-in browser.

**Reversing it.** If the administrator turns the key off later, cookies already imported stay in place until they expire or the user clicks **Clear browsing data**.